A "kill switch" button is on the roadmap for a newsroom's headline-suggestion tool, and the spec promises that Claude calls stop the second an admin presses it. Behind the button, the developer plans to turn off the company's encryption key.

With customer-managed encryption keys (CMEK), the key lives in the customer's key management service (KMS), and turning it off isn't instant. Disabling the key, or removing Anthropic's access to it, can take up to 1 hour to apply, and requests in flight during that hour might still succeed. After that the key is Unavailable and requests fail. Within about an hour of the key being disabled, Anthropic can no longer decrypt the data it protects.

The developer rewrites the spec to state a window of up to 1 hour. Re-enabling the key or restoring access reverses the action, but failed requests aren't retried.